**I heard the ElevenLabs <> Claude cookbook has a storytelling project idea. Isn't that just Claude reading a fixed story aloud in one voice? And is there anything in there for programmers?**

The story idea is interactive. The cookbook's Interactive Storyteller is a choose-your-own-adventure game in which Claude narrates, responds to the choices you speak, and each role gets a different voice character.

For programmers, the cookbook suggests a Hands-Free Coding Assistant. You describe code changes, bugs or features verbally while your hands stay on the keyboard. The cookbook calls it suited to rubber duck debugging or to pair programming solo. Both are ideas to build after learning its voice assistant.